**`forceLoginOrgUUID`, `allowedAdminConsoleOrgUUIDs`, and `enforceAnthropicSignIn`: removing an organization**

`forceLoginOrgUUID` and `allowedAdminConsoleOrgUUIDs` are the Claude Code managed settings that hold an organization's ID when an admin keeps managed settings beside the Enterprise Admin Console for Claude Code in the terminal. To undo that arrangement, the admin deletes the organization's ID from whichever of the two settings holds it. When no other ID is listed, the whole setting comes out. The admin then removes `enforceAnthropicSignIn`, if it was set. These are the first two steps of the removal, and a check of `parentSettingsBehavior` and a developer sign-out follow.